Reviewing a pull request at a real-estate software company, Ingrid sees two tickets that each ask for a link tied to one person's record, one for enrolling and one for an action. The author assumed a single call would serve both.

For user profiles, the beta namespace of the Anthropic TypeScript SDK has two distinct methods. An enrollment URL comes from `client.beta.userProfiles.createEnrollmentURL(userProfileID, { ...params })`, which calls POST /v1/user_profiles/{user_profile_id}/enrollment_url and returns `BetaUserProfileEnrollmentURL`. An action URL comes from `client.beta.userProfiles.actionURLs.create(userProfileID, { ...params })`, which calls POST /v1/user_profiles/{user_profile_id}/action_urls and returns `BetaUserProfileActionURL`.

```ts
const enrollment = await client.beta.userProfiles.createEnrollmentURL(userProfileID, { ...params });
const action = await client.beta.userProfiles.actionURLs.create(userProfileID, { ...params });
```

The first method sits directly on `userProfiles`, while the second belongs to the nested `actionURLs` resource.